**Q: What are the rules for the `x-stainless-helper` header in the Anthropic Python SDK? I need a tag for a new helper, and I'd like to tidy an old tag's name too.**

`x-stainless-helper` is the helper telemetry header, and CLAUDE.md in anthropics/anthropic-sdk-python gives four rules for it. Values come from this call, whose `StainlessHelperHeaderValue` Literal is shared with the other SDKs:

```python
helper_header("<tag>")
```

Header layers are combined with `merge_headers`, which appends helper tags instead of overwriting them. New tags are written in hyphenated lowercase, so name yours that way. The old tag has to stay as it is: existing tags must not be renamed, because telemetry matches on them.